A cache entry in Claude prompt caching is the stored prompt prefix that later requests can read. It becomes available only after the first response starts, not at the moment the first request is sent. This timing affects parallel requests that share a prefix: to get cache hits on them, send one request, wait for its response, and then send the rest.